When a developer wants Claude to gain a capability without writing code that executes the tool calls, the Claude API has a category of tools for which a declaration is enough. The tool is listed in `tools`, Claude takes it from there, and all of the execution happens on infrastructure that Anthropic operates. These are called server-side tools, in contrast to client-side tools, which the developer's own application executes.